Three checks are worth making before Claude requests on Amazon Bedrock are tagged by end customer. Is the AWS account already linked to the organization where the customers are registered? It has to be, ahead of the first ID. Does the chosen model and endpoint accept the ID? Only some do, and the others can answer with a 400. Is a successful reply being read as proof of a match? On Bedrock it proves no such thing. The mechanism is user profile attribution, and Bedrock takes the `uprof_` ID in a top-level `user_profile_id` body field.